A solo founder is building a recipe app and handles the visuals, the reusable components and the on-screen wording himself. He asks what design knowledge Claude would bring to those three jobs.

Three skills in the Design plugin from anthropics/knowledge-work-plugins match them. A skill is domain knowledge that Claude uses automatically when relevant, so he does not have to invoke one.

- `design-critique` evaluates designs for usability, visual hierarchy, consistency and adherence to design principles.
- `design-system-management` manages design tokens, component libraries and pattern documentation.
- `ux-writing` writes effective microcopy that is clear, concise, consistent and brand-aligned.

The first applies to his recipe screens, the second to his shared components and the third to his labels and messages. Each works without any integrations.